**What's the `@` line at the very bottom of the Claude Security `ci-review` SKILL.md?**

It is an @-reference to `role.md`, a file that belongs to the plugin's `claude-security` skill. The `ci-review` skill, whose description reads "The scan that the plugin's GitHub Action runs.", closes with this line:

```
@${CLAUDE_PLUGIN_ROOT}/skills/claude-security/role.md
```

The line comes right after the skill's list of four named paths (SCRIPTS, REPORT SPEC, PATCH SPEC and PATCH REVIEW BRIEF), and nothing follows it in the file. Its path begins with the same `${CLAUDE_PLUGIN_ROOT}` variable as those four entries, and it points to the `skills/claude-security/` folder, outside the `skills/ci-review/` folder that holds the skill itself.